**Decision guide: where to look for a Claude email mismatch in Ping Identity**

On Claude Enterprise plans and Console organizations with SCIM provisioning, a login fails when the email sent by single sign-on (SSO) differs from the email that SCIM provisioned. Three questions locate the fault.

**1. Which Ping product is in use?**

| | PingOne | PingFederate |
|---|---|---|
| SCIM side | Connections → Applications → [Claude app] → Attribute Mappings; source of `emails[primary].value` or `email` | SCIM provisioning connector or outbound provisioning channel; source of the email sent |
| SSO side | The app's SAML or OIDC tab; source of the `email` attribute or claim | Claude SP Connection → Attribute Contract Fulfillment; email traced back to the IdP adapter or LDAP data store |
| Mismatch confirmed when | The two sides reference different PingOne attributes | The two traces end at different directory attributes |

**2. How many people are affected?**

If most or all provisioned people share the same email format mismatch, correct the identity provider's SCIM attribute mapping, because the problem is systemic. If the count is one or two, inspect those profiles directly. PingOne administrators compare Username with Email under Identities → Users → [User]. PingFederate administrators using LDAP compare `mail`, `userPrincipalName`, `sAMAccountName` and any other attributes in the adapter mapping.

**3. Which attribute should be the source?**

Choose Email Address in PingOne, for SCIM and for SAML/OIDC alike. Avoid `username`: it is the default login identifier and may not equal the person's email. Choose LDAP `mail` in PingFederate. If `sAMAccountName` or `uid` is mapped as the email source, replace it, since either may contain an employee ID or a short username.